**Reading Bedrock inference profiles in the VS Code model menu**

Instead of displaying a full ARN, a menu entry for an Amazon Bedrock application inference profile shows either a model family or a short ID, and the tooltip holds the complete ARN. This presentation applies to the model menu on Bedrock in the new look of the VS Code extension, and Anthropic listed it as an improvement in Claude Code 2.1.334.